After leaving a veterinary practice to start a company, a first-time founder worries that the people he interviews will just be polite and say what he hopes to hear. Anthropic's Founder's Playbook gives an exercise for this. He drafts his customer interview questions by hand first, and only then asks Claude to audit them. The request is specific: flag any question that is leading, future-facing, too broad, or likely to produce a socially desirable answer rather than an honest one. The guide calls "would you use something like this?" a rookie mistake and prefers questions about the past, such as "tell me about the last time you dealt with this problem." As a last step, he asks Claude to suggest a follow-up probe for the two or three moments in the interview most likely to generate deflection.